Chapters from a serialized-fiction platform occasionally stop mid-scene with a success status. The platform uses Claude Fable models across several clouds, and its developer wants to see where each version is covered before adding detection.

A stop like that can be a classifier refusal: a safety classifier declines partway, and the Messages API response has `stop_reason` set to `refusal`. All three Claude Fable models (Claude Fable 5.2, 5.1 and 5) are listed for these refusals on the Claude API, Amazon Bedrock (bedrock-runtime), Claude Platform on AWS, Claude Models on Google Cloud and Microsoft Foundry (hosted on Anthropic). Amazon Bedrock lists two of them, Claude Fable 5.1 and Claude Fable 5. Microsoft Foundry (hosted on Azure) lists no Claude Fable model.

Detection means checking `stop_reason` before publishing the text. A refusal partway through is billed, and a refused request counts against rate limits.